"Which of these is last?" asks a developer whose real-estate assistant gets its listing tools from an MCP server. She wants the tool descriptions reused between turns and knows that the caching marker normally goes on the final tool, but she never wrote these tools out one by one.

The Claude API handles this case for prompt caching. The marker is `"cache_control": {"type": "ephemeral"}`, a breakpoint that ends the cached prefix. When tools arrive through an `mcp_toolset` entry, the developer has no control over their order inside the set. She therefore adds `cache_control` to the `mcp_toolset` entry itself. The API expands the set into its tools and applies the breakpoint to the final one, so she has no need to work out which tool that is.